Was the page blocked, or did retrieval itself go wrong? Claude Platform's web fetch tool uses distinct codes for the two. An HTTP error during the fetch is reported as `url_not_accessible`. A block has several possible causes: domain filtering rules, which include your organization's settings, or Anthropic-side restrictions covering cases like `robots.txt`, private addresses, and apparent credentials in the URL that you never supplied. Any of those blocks is reported as `url_not_allowed`.